**If two alerts turn out to come from the same bug, the workshop's postmortem counts them as one incident, right?**

Right. The postmortem-report skill in Anthropic's "Ship Your First Managed Agent" workshop requires a table of pages, where a page is an on-call alert, with three things per row: page id, service and root cause. Its rule reads: "Pages that share a root cause are one incident; mark the others as symptoms." This matches the workshop's scenario, in which three pages fire within half an hour at 2am (inventory slow, checkout slower, cart throwing errors) and the on-call engineer doesn't yet know whether that is one problem or three.